A new returns-inspection add-on sits finished on a developer's laptop at a camera rental shop. He has found a call that sets what Claude loads in Slack, but he sees nowhere in it to send his files.

He needs two APIs on Claude Platform, because the jobs are split. The Plugins API handles the plugin itself: uploading it, changing its contents, and listing the organization's plugins. The Claude Tag Bundle plugins endpoints handle which plugins a Bundle loads, where a Bundle is what gives Claude tools in the Slack channels and workspaces that it's attached to. Those endpoints read the Bundle's list of plugin IDs and replace it.

So he uploads through the Plugins API, takes the `plugin_` ID from its listing, and sends the Bundle's full list with that ID included. The Claude Tag API is a beta limited to Claude Enterprise organizations.